**A brand system as a shared skill in Claude Cowork**

Claude Academy's design use case "Encode the brand as a skill" is listed at about 15 minutes. In it, a design team uses Claude Cowork to convert its brand documents into a shared skill named /on-brand. A skill here is a reusable command that carries the team's rules, and the goal is that Claude's output stays on-brand across the whole organization.

Claude draws the brand from two kinds of input. The first is connectors, which let Claude work directly with a team's systems. You add one connector for each tool Claude should use, and you control the permissions and access. The Figma connector reads published variables, type styles and components straight from the library file. The Notion connector pulls the brand guidelines and the voice doc from the place where the team already maintains them. GitHub is optional: when connected, it lets Claude read the design-tokens package, which keeps the skill in sync with what ships.

The second input is a working folder on your machine. You gather files such as the brand guidelines PDF, the voice and tone doc and the tokens JSON into one folder, then grant Claude access to it in the Claude desktop app. Claude reads from that folder and also writes the skill definition back to it.

The finished skill holds the team's tokens, type scale, voice rules and refusal list. When it is shared workspace-wide, marketing, product, sales and support all generate from one system, and the design team stops acting as the brand police after the fact.